The 2026 State of AI Agents Report said that the survey run by Anthropic and the research firm Material produced "a clear picture of technology in transition." The report named three movements in how AI agents were used. The first was from task automation to strategic impact, the second from single-function pilots to cross-functional deployment, and the third from incremental efficiency to fundamental shifts in how work gets done.